When history offers no free cost-per-task figure, fresh Claude API calls can generate one. The project's eval serves as the traffic; lacking an eval, a representative sample of real requests is replayed, and `usage` is totaled by task. These calls are billed, so the likely cost is worked out in advance from token estimates and live pricing and approved by the user first. `/claude-api cost-optimize` calls this option the paid baseline run.